**Which procedure goes first for a compromised beta tunnel?**

Not every compromised MCP tunnel in Claude Enterprise begins with the standard steps. When the tunnel's page lacks a **Connect tokens** section, or displays a **Beta token** or a **Beta** badge, a different procedure runs ahead of them: the response for a research preview tunnel. Any one of those three signs is sufficient. A team that arrived at the compromise response because the research preview procedure sent it there does not go back and repeat that procedure.